Protected health information (PHI) has to stay out of one kind of Claude workspace: any that uses Enterprise Frontier Safeguards (EFS), Anthropic's Zero Data Retention offering in beta. Having signed a Business Associate Agreement (BAA) makes no difference, since EFS falls outside that agreement's coverage. It also isn't among the HIPAA-eligible services.